**Plan mode's limit on mod approvals**

Plan mode in Claude Code restricts an installed mod that handles the `tool.check` event. The mod can't approve a file edit or another call that isn't read-only, though it can still block such a call. `PreToolUse` hook approvals face a matching limit in this mode. To lift the limit on both hook and mod approvals, approve the plan or switch to another permission mode.